**Q: My worry with generated lessons is being sent to hunt for some video or diagram I don't have. How does Anthropic's `k12-lesson-differentiation` skill deal with materials?**

Its classroom-ready rule says the tiers run on what the teacher already holds. Any resource named in a worksheet or the plan must be one of three things: a printed block in the package, equipment the classroom has, or a sourced resource with its access path stated. That path means the exact title and source, plus a link when one could be confirmed. Resources harder to get than that stay out unless the teacher steered toward them. If a task depends on a visual, the visual prints on the worksheet that uses it, or the task is rewritten to work from what does print.